Argo CD full syncs of the Claude Enterprise MCP tunnel stack each run the setup component, the part that stores the certificates in a Secret. There are two exceptions: the chart value `setup.skip` is `true`, or you use your own server certificate. On installs where a setup token is used to create the certificates, these repeat runs don't depend on the token. Once the component has succeeded for the first time, it makes no API call, and the syncs that come later work with no token present.